Scores in a board-game café's tally app are whole numbers, and the reviewer of a Go pull request asks what argument description actually gets produced for the adding function, since no JSON appears in the code.

The app uses the tool runner (beta) in the Claude API's Go SDK, which runs tools when Claude calls them and generates each input schema from struct tags. This struct:

```go
type CalculateSumInput struct {
	A int `json:"a" jsonschema:"required,description=First number"`
	B int `json:"b" jsonschema:"required,description=Second number"`
}
```

yields this `input_schema`:

```json
{
  "type": "object",
  "properties": {
    "a": { "type": "integer", "description": "First number" },
    "b": { "type": "integer", "description": "Second number" }
  },
  "required": ["a", "b"]
}
```

The struct becomes an object, and both `int` fields appear as `"integer"` properties. Their lowercase names match the `json` tags, the descriptions are carried over, and each field tagged `required` lands in the `required` array.